**InvokeModel or Converse for resumable turns?**

Pick InvokeModel. On Amazon Bedrock's `bedrock-runtime`, Converse doesn't support resuming a Claude turn with a resumption token, and neither Bedrock option supports it in AWS GovCloud. Outside Bedrock, a team can use the Claude API, Microsoft Foundry, Claude Platform on AWS, or Claude Models on Google Cloud in its Google managed or Anthropic managed form. The feature is Resumable Messages, and it has beta status on all of them.